**Our staff have Git for Windows installed per user, not in Program Files. Can Claude Desktop use that copy for SSH?**

Yes, with Claude Desktop 4.4212.0 or later. An administrator can name an OpenSSH client under each user's `AppData\Local` folder for SSH remote sessions, and a per-user copy of Git for Windows is one example. Use it only on devices with one user, not on devices that several users share.

Install the client and update Claude Desktop before you deliver the settings. Versions before 4.4212.0 reject a per-user path, and every SSH connection on the device then fails. Where your packaging allows it, install under Program Files instead, because the user can replace a client kept under `AppData\Local`.